An events planner grows tired of approving every small step while Claude works through a long Cowork task on her company's Team plan. She sits by the screen just to keep it moving.

Cowork's "Automatically approve" mode fits her case: Claude carries on without stopping to ask about each step, and she can switch modes within any session. Whether she has the option depends on her owner. The setting **Allow "Automatically approve" mode**, in **Organization settings > Capabilities** on Team and Enterprise plans, decides if members may use it. It is on by default. If an owner turns it off, the mode is missing from members' selector altogether. Organizations that have enabled HIPAA should consult the Unified Claude Coverage for HIPAA customers article for how it applies to them.